**Q: Backbone generation in binder-gauntlet: inputs, outputs, time, memory?**

Backbone generation is step 1 of binder-gauntlet, the binder design workflow in Anthropic's life-sciences repository, and it runs on GPU. Its inputs are the prepared `target/` folder, the site residues and a length range. You run the generator's own command line as recorded in your `TOOLS.md`, writing into `backbones/<batch>/`.

The output is one model per candidate backbone, in complex with the target. A batch of 50–200 candidates typically takes minutes to tens of minutes, and at these sizes memory use stays well inside a 40 GB card. Those times are orders of magnitude for a first run, so check them against your own first small batch.